Three proposals sit on a principal investigator's desk, and she wants a simple way to compare them before assigning one to a new hire. The Risk Assessment and Assumption Analysis skill in Anthropic's Bio-Research plugin offers a two-axis evaluation, which it calls the most important concept in problem choice. The X-axis is likelihood of success. The Y-axis is impact if successful. Each proposal can be considered along both dimensions. This particular skill concentrates on the X-axis. Its job is to help users move a project rightward, toward a higher likelihood of success, through systematic risk analysis. If the investigator favors a high-impact proposal with poor odds, the skill's workflow of listing assumptions, scoring them and planning mitigation for the riskiest ones is aimed at improving those odds.